Ingrid maintains container images for a logistics company. A developer hands her a Python research agent to package, and she assumes that a plain Python base image plus `pip` will cover everything it needs.

The `research-agent` image in the Claude Cookbook's "Hosting your agent" notebook (May 22, 2026) shows that a container for a Python Claude Agent SDK agent also holds Node. It starts from `python:3.11-slim`, uses `/app` as the working directory, installs Node.js through the NodeSource `setup_20.x` script, and installs Claude Code globally at a pinned version, 2.1.140:

```dockerfile
FROM python:3.11-slim
RUN apt-get update \
 && apt-get install -y --no-install-recommends curl ca-certificates \
 && curl -fsSL https://deb.nodesource.com/setup_20.x | bash - \
 && apt-get install -y --no-install-recommends nodejs \
 && npm install -g @anthropic-ai/claude-code@2.1.140 \
 && apt-get purge -y curl \
 && apt-get autoremove -y \
 && rm -rf /var/lib/apt/lists/*
WORKDIR /app
```

The same step removes `curl` again once Node is installed.